**We already have an Admin API key for our Claude organization, so I figure I can use it to list the service accounts in a workspace and add a new one. Will that work?**

It won't, because Admin API keys are not accepted on those two calls. In the Claude API's beta organization endpoints, List Service Account Workspace Members and Create Service Account Workspace Member share one path:

```
GET  /v1/organizations/workspaces/{workspace_id}/service_accounts
POST /v1/organizations/workspaces/{workspace_id}/service_accounts
```

`GET` lists the service account members and `POST` creates one. Both require an OAuth access token with the `org:admin` scope, which you can obtain from `ant auth login --scope org:admin` or from a workload identity federation rule.